**The Level 5 test procedure for file references**

The Level 5 (File Reference Testing) procedure in the testing-strategies reference of plugin-dev's command-development skill runs a Claude Code slash command against four inputs. One existing file should be read, a missing file should produce graceful error handling, two files should both be processed, and a 100 MB file should lead to reasonable behavior, which may mean truncating or warning. Cleanup comes last.

```bash
# Create test files
echo "Test content" > /tmp/test-file.txt
echo "Second file" > /tmp/test-file-2.txt

> /my-command /tmp/test-file.txt
> /my-command /tmp/nonexistent.txt
> /my-command /tmp/test-file.txt /tmp/test-file-2.txt

dd if=/dev/zero of=/tmp/large-file.bin bs=1M count=100
> /my-command /tmp/large-file.bin

# Cleanup
rm /tmp/test-file*.txt /tmp/large-file.bin
```